# Decision guide: adding automatic behavior to a Claude Code plugin

A hook in Claude Code triggers an action at a set point in its lifecycle, for instance after each file edit. These questions settle how to add one to a plugin.

**What should the hook run?** There are five options: a shell command, an HTTP request, a call to an MCP tool, a prompt sent to a model, or a subagent.

**Does it need to draw in the Claude Code interface?** If so, write the hooks as JavaScript functions, which execute inside Claude Code. List the module file under a `modules` key in `hooks/hooks.json`. A plugin that includes such a module is known as a mod.

**Where should the definition live?**

- If the hook already exists in `settings.json`, copy it without changes into `hooks/hooks.json` at the plugin root, below a top-level `"hooks"` key. The two share one shape.
- If you prefer the manifest, `.claude-plugin/plugin.json`, use its `hooks` key. Claude Code loads hooks from the key and from the file, so you can use both.
- An agent file's frontmatter is the wrong place. For plugin agents, Claude Code ignores `hooks` along with `mcpServers`, `permissionMode`, and `initialPrompt`. Hooks and MCP servers have to be declared at the plugin level.

**Should it run only some of the time?** Registration happens when a session loads the plugin, and the hook fires on its event from then on, whether or not anyone has used the plugin's skills or commands. To restrict it, write a narrower `matcher`, the field that selects what the hook responds to.